**Q: I just want to try single-cell QC on my own Claude.ai account. Do I have to unzip the skill into some folder on my laptop first?**

No. Unzipping into a local folder is the Claude Code procedure; in Claude.ai you upload the zip file. As an individual Claude user, you add the single-cell-rna-qc skill, which handles quality control on single-cell RNA-seq data, like this:

1. Download the ZIP file for the single-cell-rna-qc skill.
2. Open skills in Claude and select Add.
3. Choose the upload option, then select the skill zip file.

Should skills or Add be missing, search Settings for "Code execution" and make sure it's on. On a Team or Enterprise plan, contact your team admin.